**Tidying up after a spending-cap experiment**

Aisha, a student developer, has finished trying spend caps on an agent in a Python notebook. The session and the environment it ran in are still around, and she wants to put both away in a sensible order.

The Claude Cookbook notebook on Claude Managed Agents session budgets, published July 23, 2026, ends with a cleanup that she can follow. It first waits for the session to be idle, then archives the session, and finally archives the environment. Both archive calls carry the `managed-agents-2026-04-01` beta:

```python
from utilities import wait_for_idle_status

BETAS = ["managed-agents-2026-04-01"]

wait_for_idle_status(client, session.id)
client.beta.sessions.archive(session.id, betas=BETAS)
client.beta.environments.archive(env.id, betas=BETAS)
print("archived")
```

Here `client` is an `anthropic.Anthropic()` instance, `session` and `env` are the session and environment created earlier, and `wait_for_idle_status` is a helper that the notebook imports from `utilities`.